The Base44 connector for Claude, an integration in the claude.com marketplace for building and managing Base44 apps, lists five tools on its page:

```
create_base44_app
edit_base44_app
list_user_apps
list_entity_schemas
query_entities
```

Two of the names include "base44" and end in "app", two begin with "list", and the last begins with "query". Base44 is described in its marketplace listing as an AI-powered app builder.